Version v2.1.239 marks the threshold for getting fullscreen rendering, a research preview, by default in Claude Code sessions that receive no feature flags from Anthropic. What counts is the version of the machine's first launch: v2.1.239 or later means fullscreen, unless Claude Code no longer offers the fullscreen startup dialog there, which means classic. Sessions with telemetry off fall in this group, as do those running through Microsoft Foundry, Amazon Bedrock, or Google Cloud's Agent Platform. Environment variables, a saved `tui` setting, and other overriding conditions rank above this rule.